After an acquisition, one engineer inherits two chat products: a fitness-coaching app and a pharmacy-technician exam trainer. Her handover notes say the first stays on the answering model through "sticky routing" and the second through "fallback state." She suspects the products behave differently and considers standardizing the behavior.

On Claude Platform the two terms describe one goal. When the requested model declines and a fallback model answers, the conversation should continue on the model that answered. The mechanism depends on how the product falls back:

| Way of falling back | What keeps later turns on the answering model |
| --- | --- |
| Server-side fallback | Sticky routing |
| Client-side fallback | Fallback state |

So the fitness app uses server-side fallback and the exam trainer uses client-side fallback. If Claude Opus 5.5 answers for Claude Opus 5.6 in either one, follow-ups are meant to remain on Claude Opus 5.5.